**The 200 response of Delete a Memory Store**

The Claude API's beta Delete a Memory Store endpoint, `DELETE /v1/memory_stores/{memory_store_id}`, answers a successful request with status 200 and a JSON body of three fields. In the example shape below, the values of `id` and `memory_store_id` are placeholders for the deleted store's `memstore_...` ID. The `id` field is deprecated in favor of `memory_store_id`.

```json
{
  "id": "id",
  "memory_store_id": "memory_store_id",
  "type": "memory_store_deleted"
}
```